**The `input_tokens` trigger in a TypeScript tool runner**

`input_tokens` is the trigger type that starts automatic server-side compaction, in which the Claude API summarizes the conversation. The trigger belongs to a `compact_20260112` edit in `context_management`, sent with the `compact-2026-01-12` beta. Its `value` takes over from the old `contextTokenThreshold` and cannot be lower than 50,000 tokens. In the TypeScript SDK for API version `2026-10-21`:

```typescript
const runner = client.beta.messages.toolRunner({
  // ...
  betas: ["compact-2026-01-12"],
  context_management: {
    edits: [{ type: "compact_20260112", trigger: { type: "input_tokens", value: 100_000 } }]
  }
});
```